`customer-inquiry-intake`, the RFQ (request for quote) intake skill in the Claude for Manufacturing plugin, states how its bid/no-bid recommendation degrades when data is unavailable. With no capability profile for the plant, the recommendation is constraint-free and says so, because manufacturability could not be checked. With no closed-work-order cost from the ERP, the skill scores on capability and dates alone and says so, since there is no actual-cost comparable. With no prior quote history, it states that no precedent exists to compare against, and it does not read the absence as a new part.